Something has to copy an agent's persistent notes onto the sandbox when Claude Managed Agents runs on a `self_hosted` environment. Each attached memory store (a public beta collection of text files that outlives sessions) is downloaded into `/mnt/memory/<store-name>/` and periodically reconciled with the store. The component doing this is the SDK worker, `EnvironmentWorker`, in Python, TypeScript or Go. Choosing the `ant` CLI worker instead leaves stores unmounted. The feature is unavailable for self-hosted environments on Claude Models on Google Cloud (Anthropic managed) and on Claude Platform on AWS.